Kenji has moved a pilot group from Claude Desktop on a cloud provider to Claude Enterprise, and he is emailing each person to ask whether any folders went missing.

The migration records this itself. When it leaves folders out because they fall outside the `allowedWorkspaceFolders` list, the `gaps` entry in the migration's status file lists `sessions`, `projects`, or both. Claude also writes a warning to `main.log` that contains these words:

```
left one or more folders unconnected
```

The warning gives a count of the folders without their names, so Kenji still has to work out which ones are affected.

One limit applies. A migration that ran on a release before Claude Desktop 7.37095.0 wrote neither these `gaps` entries nor the warning. For such a computer, an empty `gaps` is no proof that every folder arrived.